**Is the managed policy enough for a worker on AWS?**

Attaching `AnthropicSelfHostedEnvironmentAccess` to the worker's IAM principal is only part of the IAM setup for a Claude Managed Agents (beta) self-hosted sandbox on Claude Platform on AWS. The worker, your process that claims sessions and runs their tool calls, needs two further permissions from AWS Security Token Service. Write a policy yourself and grant both to that principal. The actions are `sts:TagGetWebIdentityToken` and `sts:GetWebIdentityToken`.